**Q: My parser handles `thinking` blocks fine. Is that the only kind of reasoning block the Claude API returns?**

There are two kinds: `thinking` and `redacted_thinking`, and your code has to keep both. For each block, plan for its summary, its signature, how it streams and how it goes back to Claude.

Summary text appears when `display` is `"summarized"`. A block with empty text is still valid if it has a signature. Store the whole signature, and when streaming, build the message with the SDK's helper so the `signature_delta` event isn't lost. In later requests, return every assistant turn exactly as it arrived, `redacted_thinking` blocks included. Editing, reordering or dropping a block from a run of blocks produces a 400 `invalid_request_error`, and a thinking block can't be written by hand.